**I just added Markifact's ad library plugin to Claude and I'm a bit lost, honestly. Is there anything built in that shows a newcomer how it all works?**

There is. Ad Library by Markifact includes a skill called `getting-started`, intended for onboarding or for guidance on the plugin's workflow. It teaches how to use the Markifact plugin in three areas: discovering and running marketing operations, selecting connections and accounts, and working with files. The searching of public ad libraries for competitor ads belongs to the plugin's other skill, `ad-library`. When your question is about how the Markifact plugin's workflow fits together, `getting-started` is the skill meant for that purpose.